# Review notes: a task-tracker MCP server before Connectors Directory submission

The team plans to submit this remote MCP server to Claude's Connectors Directory. It exposes three tools that work on the signed-in user's task list. The annotations currently set on each tool are:

| Tool | `title` | Hint annotation |
|---|---|---|
| `list_tasks` | present | `readOnlyHint` |
| `search_tasks` | missing | `readOnlyHint` |
| `delete_task` | present | missing |

**Annotations, blocking.** The directory requires every tool to carry a `title` and whichever of `readOnlyHint` or `destructiveHint` applies. Only `list_tasks` passes. Give `search_tasks` a `title` and add `destructiveHint` to `delete_task`. The developer portal flags tools that lack these, so both gaps would surface during submission.

**Authentication, blocking.** The server has no authentication yet. That is allowed for public data, but these tools act on a user's account, which calls for OAuth 2.0. The team asked whether OAuth has to wait for Verified status. It doesn't: authentication works with Claude's client without Verified status or any separate approval.

**Testing, incomplete.** Only `list_tasks` has been run from Claude. Add the server to Claude as a custom connector and call all three tools from a conversation, since the portal's **Test & launch** step asks the submitter to confirm that testing.

**Documentation and security.** The current docs name the tools and stop there. Every submitted connector has to provide clear setup and usage instructions and meet Anthropic's security standards, so write those instructions before submitting. The rule that local connectors must include privacy policies is aimed at local servers, but this remote listing still needs a privacy policy URL.